A school principal keeps hearing that she should hand more over to AI, but she isn't sure what handing over means beyond typing a request. Anthropic's guide "Working with Claude Fable 5 in Claude Cowork" (July 16, 2026) gives a definition: delegating in Claude Cowork means handing Claude a decision she would normally make herself. The guide names three ways to do it.

She can delegate the approach, by giving Claude the material and describing the outcome she wants. She can delegate the procedure, by letting Claude Fable 5 pick the right skills, which are saved procedures her team uses, without naming them or their order. She can delegate the timing, by describing the outcome of work she wants repeated so that Claude sets up the schedule and turns it into a recurring task.